**Q: How reliable is Claude Sonnet 5 at aggregate questions when the whole table sits in the prompt, and what's the other way to set it up?**

It did poorly in Anthropic's test of August 19, 2026: 25 aggregate questions over a 1,862-row liquor-sales CSV, graded by exact match against answers computed with pandas. With the CSV in context, Claude Sonnet 5 got 6, 7, and 7 of 25 right across three runs, a mean of 26.7%. Those runs had thinking disabled (the in-context setup cannot complete at the default), a 4,000-token output cap, and no prompt caching. The other setup in that test keeps the data in a file: upload the CSV through the Files API and give the model the `code_execution_20260120` tool.